**Q: How do I read and change the data controls for a Google project using the Anthropic Go SDK, and how do I tell it which project I mean?**

Identify the project by its project number, passed as a string. The methods are on the beta service `client.Beta.Organization.Providers.Google.Projects.DataControls`: `Get` reads the data controls and `Update` changes them.

```go
// query is an anthropic.BetaOrganizationProviderGoogleProjectDataControlGetParams
controls, err := client.Beta.Organization.Providers.Google.Projects.DataControls.Get(ctx, projectNumber, query)

// params is an anthropic.BetaOrganizationProviderGoogleProjectDataControlUpdateParams
updated, err := client.Beta.Organization.Providers.Google.Projects.DataControls.Update(ctx, projectNumber, params)
```

Both use the path /v1/organizations/providers/google/projects/{project_number}/data_controls, with GET for `Get` and POST for `Update`. Either call returns `*anthropic.BetaGoogleManagedProjectDataControls` and an `error`, so one piece of code can handle both results.